`pac:master`, `pac:read` and `pac:read:admin` are the three classic Zoom OAuth scopes grouped under PAC in the classic scopes reference of the Zoom plugin for Claude (anthropics/knowledge-work-plugins). `pac:read` is described as "View your audio conference info", and `pac:read:admin` as "View all users' audio conference info". `pac:master` has no description in the reference. Each of the three is associated with a single API, and it is the same one in every case: "List a user's PAC accounts".